**`status.last_checked_at` as a warning sign**

`status.last_checked_at` stops moving when Anthropic's daily check of a customer-owned storage bucket reaches no result. During that time `status.healthy` stays as it was, and a Claude API organization webhook endpoint (beta) might miss both `external_storage.failed` and `external_storage.recovered` until some check does reach a result. A removed or changed IAM role can be the cause, so review the roles that give Anthropic access. Both fields come from the Admin API's bucket request, which needs `anthropic-beta: efs-2026-10-01`.